**Q: If my proposed rollup rule overlaps another one, the review skill will reject it or make me split it, right?**

No, overlap alone never leads to either outcome. Check 2 of the tres-rollup-review skill, in the TRES Finance plugin for Claude Code, is informational only. It looks for another Active or Pending rule, or another candidate rule, on the same `internalAccountId` + `assetId` + `platform` + `balanceFactor`, with intersecting dates and non-disjoint filters. Such a rule can claim some of the same sub-transactions. The skill surfaces the overlap as a note giving the other rule's name and id and up to 3 example transaction hashes. It tells Claude never to DROP a rule or force a split for overlap alone.